**A dataset goes in once, a chart comes back out**

A school district's analytics tool lets staff ask Claude repeated questions about one large attendance file. The current code attaches the file's full contents to every request. Staff also ask for charts, and the developer has no clear way to get the generated files back to them.

The Claude Files API handles both directions. For input, you upload a file once and refer to it by its `file_id` in later requests, so the tool stores that identifier and sends it in place of the file. For output, the Files API lets you download files that skills or the code execution tool create. A chart produced by the code execution tool, or a spreadsheet produced by a skill, can be downloaded this way and handed to the person who asked for it.